Wei owns a wholesale tea business and has just added the Macaly Cloud plugin to Claude. Facing an empty chat box, he doesn't know how technical his first message has to be.

The plugin's listing in the Claude marketplace shows sample requests written in ordinary language:

- "Build a website for my business and publish it."
- "Create a landing page with a signup form that saves leads."
- "Build a customer portal where clients can sign in."
- "Create a dashboard to track orders and inventory."
- "Add a database to my app so it remembers what users enter."

Each states an outcome in one sentence. Since Wei's worry is knowing what has been ordered and what remains in the warehouse, the dashboard request fits him word for word. The portal request would suit the cafés that buy from him.